# Timeline: one session in the Archil EDGAR demo

In anthropics/claude-quickstarts, the Archil EDGAR demo gives every managed-agent session its own Archil sandbox. Its control plane is an ordinary self-hosted environment, which acts as a work queue that a host process polls. A session goes through these stages.

1. **Polling.** `start.sh` launches `WORKERS` pollers, 3 by default, running `ant beta:worker poll` on the host.
2. **Claim.** A poller claims a session and `on-work.py` runs once for it. That poller handles nothing else meanwhile, since the `ant` CLI stops a work item when `on-work.py` returns.
3. **Boot, about 30s.** A sandbox starts from the stock `python:3.13` image and installs the `ant` and `archil` CLIs. Helpers in `sandboxes.py` create it and run commands over its process API, a websocket that streams stdout and stderr and reattaches after a dropped connection. `ARCHIL_CLIENT_VERSION` pins Archil's install script; for production the README says to vendor the binary.
4. **Mount.** `archil mount --shared` attaches the disk at `/mnt/edgar`. Shared mode lets many sandboxes read the disk at once, and the mount stays read-only until a path is checked out.
5. **Checkout.** `archil checkout reports/<session>` gives this one client exclusive write access to that directory. It is the only path the session checks out, so analysts neither block one another nor overwrite the data or another report.
6. **Work.** `ant beta:worker run` runs until the session idles.
7. **Teardown.** The script checks the path in, unmounts the disk and deletes the sandbox.

A failure takes a shorter route. When `on-work.py` exits non-zero, for example on a bad disk ID or an expired token, the poller stops the work item and the session is not re-queued. The remedy is to correct `.env` and create a new session.